**Q: How does the beta user profiles resource differ from the generally available one? I assumed it had its own separate fields and always sent a beta value.**

That assumption is out of date as of version 2.17.0 of Anthropic's `ant` CLI (2026-12-07). In that release, the beta user profiles resource stopped sending a beta value by default and took on the same fields as the generally available resource, plus `policy_attestations`. It kept the enrollment URL method. Besides `policy_attestations`, it gained eligibility list methods (list, retrieve and download), `programs`, `enforcement_status`, `enforcement_actions`, and a filter on enforcement status when listing. Reading or writing `policy_attestations` needs the beta value `platform-efs-attestation-2026-11-05`.